**UploadFile, ListFiles and DeleteFile in the Claude Files API**

UploadFile, ListFiles and DeleteFile are three operations of the Claude Files API, which is out of beta. UploadFile adds a file, ListFiles returns the files, and DeleteFile removes the one named by `file_id`.

```
POST   /v1/files              UploadFile
GET    /v1/files              ListFiles
DELETE /v1/files/{file_id}    DeleteFile
```

Uploading and listing share a path and differ only in the HTTP method.